`plugin/skills/k12-lesson-differentiation/references/science.md` is a file in the GitHub repository anthropics/k12-teacher-skills, which holds the agent skills included with Claude for Teachers. Titled "Science — differentiation pedagogy", it is the reference that the `k12-lesson-differentiation` skill loads when the subject of the lesson is science. The file sets out eight differentiation rules, and the skill tells Claude to apply all eight to every lesson it differentiates.